**Other scripts keep running, and the tool may be called again**

Two things follow when a client cuts off a custom tool call in a Claude Managed Agents session with async tools (beta). The rest of the agent's scripts carry on, since only the calling script receives the error. And the same tool might be requested once more, so your code has to handle a repeat safely. For example, a deploy tool stopped partway could be invoked a second time. The event that cuts the call off is a `user.custom_tool_result` marked as an error.